**Q: I'm auditing some services I inherited. They use Claude Sonnet 5.5, Sonnet 5, Sonnet 4.6 and Haiku 4.5. What do these cost, and can they all take the same size of prompt?**

Base prices per million tokens on Claude Platform are as follows. Claude Sonnet 5.5 and Claude Sonnet 5 both charge $2 for input and $10 for output. Claude Sonnet 4.6 is more expensive, at $3 and $15. Claude Haiku 4.5 comes in at $1 and $5.

The size limits split your list in two. All three Sonnet models have a 1M-token context window and can output up to 128K tokens. Claude Haiku 4.5 is smaller on both counts, with a 200K-token context window and 64K max output.